Priya, a computer-vision engineer, needs individual frames for her model, but her team refuses to give up the smooth picture that users see in their Windows app. She assumes she has to pick one or the other.

According to the Zoom plugin's Windows Video SDK guide in Anthropic's knowledge-work-plugins repository, both rendering paths of the Zoom Video SDK can run simultaneously. In this hybrid approach the Canvas API, where the SDK renders to a window, handles display. The Raw Data Pipe, which hands frames to a delegate, handles processing:

```cpp
// Use Canvas for display
user->GetVideoCanvas()->subscribeWithView(displayHwnd, aspect, resolution);

// Use Raw Data for processing (different delegate)
user->GetVideoPipe()->subscribe(ZoomVideoSDKResolution_360P, processingDelegate);
```

The guide advises a lower resolution on the processing subscription to reduce CPU load, and its example uses `ZoomVideoSDKResolution_360P`, which is 640x360.